**SCIM groups and manual groups in Claude Enterprise**

SCIM groups and manual groups are the two kinds of group in a Claude Enterprise organization. A SCIM group is synced from an identity provider such as Okta or Entra ID, and its membership is managed in that provider. A manual group is created in Claude, and its membership is managed in Claude's organization settings. An organization can use both kinds together, and either kind can be assigned to a custom role.